# Quiz: what happens to this plugin upload?

These questions cover uploads to the Plugins API for Claude Enterprise organizations. The manifest is `.claude-plugin/plugin.json`, and a top-level `SKILL.md` is a skill file with YAML frontmatter at the root of the upload.

**1. The top-level `SKILL.md` frontmatter declares `mcpServers` and `hooks`. Which reach the manifest?**
Only `mcpServers`. Declaring components under a manifest key makes the server merge those keys, but `hooks` stay with the skill.

**2. That frontmatter has `version` and `license`. `plugin.json` sets its own `version` and no `license`. What results?**
The `plugin.json` version stands, because `plugin.json` wins wherever both files set a value. The license comes from the frontmatter.

**3. The frontmatter's `name` is 80 characters and its `description` is 700. `plugin.json` sets neither `displayName` nor `description`.**
The first 64 characters of `name` become `displayName`, and the manifest keeps the first 500 characters of the description.

**4. A small archive holds a huge log file, and content scanning is on.**
If the files together unpack to more than 50 times the size of the archive that Anthropic stores, the upload returns `400` and its `message` says that the files are too repetitive. Anthropic can change that ratio. Remove or shorten the offending file, which is often a log or a data file.

**5. The request body is 230 MB.**
The response is `413`. Uploads stop at 200 MB, and marketplace validation stops at 32 MB.

**6. The response is `409`. Name the possible causes.**
A name is taken, a version's `content_scan` reads `processing`, or a conflicting upload is in progress.